To turn a Linear @mention into agent work, the Linear × Claude Managed Agents quickstart creates a Managed Agents session tagged with routing metadata and answers Linear with a 200. The agent's run takes place on Anthropic infrastructure, where Claude continues until the session is idle. The mention enters through the `/linear-webhook` route, and the file responsible for `sessions.create` plus the `user.message` carrying the routing metadata is `src/agent.ts`.